**Our `confirm` prompts for a fixed list of risky desktop tools. If a teammate implements another tool next month, is it gated too?**

It isn't. In the beta computer toolset of Anthropic's Python and TypeScript SDKs, a `confirm` approval callable that asks only about listed tools lets all others through, future additions included. Invert the logic to fail closed: auto-approve just the tools that don't affect the desktop, namely `screenshot`, `zoom`, `cursor_position`, and `wait`, and ask about the rest. In Python, with `ask_user` as your own prompt function:

```python
from anthropic.tools.computer import BetaComputerConfirmContext

NO_EFFECT = {"screenshot", "zoom", "cursor_position", "wait"}

def confirm(context: BetaComputerConfirmContext) -> bool:
    if context.member in NO_EFFECT:
        return True
    return ask_user(f'Allow the "{context.member}" tool?')
```